**I figured a running result was fine as long as a `tool_reference` block was the only thing in it. Why do I get "a `tool_result` that holds a `tool_reference` block"?**

Being the only block doesn't help. On the Claude Messages API, a call that returns `tool_reference` blocks accepts just one result, so any running result or late result with such a block in `content` gets this 400 error.

When the offending result is the call's first, wait until the tool has finished and send one final result in its place. Include nothing but the `tool_reference` blocks. Text, an image, or a document next to them causes a different 400 error, `cannot be mixed with other content`.